**Imports for the propagator setup when tracing the Anthropic TypeScript SDK**

*Propagator for `@anthropic-ai/sdk` tracing: which classes, imported from where?*

Two packages are involved. `@opentelemetry/core` supplies all three classes: `W3CTraceContextPropagator`, `W3CBaggagePropagator`, and `CompositePropagator`, which combines the other two through its `propagators` array. `@opentelemetry/api` supplies `propagation`, whose `setGlobalPropagator` method registers the result.

```typescript
import { propagation } from "@opentelemetry/api";
import {
  CompositePropagator,
  W3CBaggagePropagator,
  W3CTraceContextPropagator,
} from "@opentelemetry/core";

propagation.setGlobalPropagator(
  new CompositePropagator({
    propagators: [new W3CTraceContextPropagator(), new W3CBaggagePropagator()],
  }),
);
```

The Anthropic TypeScript SDK uses this registered propagator to send the `traceparent` and `baggage` headers. The step is needed because the `TracerProvider` in `@opentelemetry/sdk-trace` registers no propagator of its own.